On a single-cell map from her tumor biopsy data, Priyanka spotted a small island of cells sitting apart from every large cluster. Her first thought was to type out a description for Claude, something like "the patch near the upper left, kind of between two groups," which felt imprecise.

The single-cell map viewer in Claude Science lets her point instead. Working on a computer with Claude Science added, she clicks **Select** in the viewer and draws an outline around the cells she means. Then she clicks **Ask Claude**. Her question is now about that specific group of cells, marked directly on the map, so she doesn't have to describe their location in words.